"Move chats into projects" is a beta that Anthropic's Claude changelog announced on Dec 14, 2026. It lets a person using Claude move their own chats into their private projects. Two conditions are part of the announcement: the chats are the user's own, and the destination is one of that user's private projects. The beta is offered on three plans, which are Pro, Max, and Ultra.